The bell at the top of the page in Claude's new Organization settings layout (Team and Enterprise plans) shows notifications and requests when you select it. There is one exception. In an organization that has Home, a page listed above the menu's sections, notifications and requests are found on Home instead of behind the bell.